`sshHostProgramsPreinstalled` must be unset or `false` for Claude Desktop to resume a Claude Code session saved on an SSH host on Amazon Bedrock, because the feature isn't available to a device that uses preinstalled programs. Resuming also requires the Claude Code engine to have a credential on the host. Either the credential kind works on a remote host, or a launcher named in the host's managed settings starts Claude Code and supplies the credential.